Promoting or rolling back a CodePush deployment on Bitrise from an AI assistant uses `codepush_promote_deployment` or `codepush_rollback_deployment`. A deployment is created with `codepush_create_deployment`, changed with `codepush_update_deployment`, and removed with `codepush_delete_deployment`. For reading, `codepush_get_deployment` gets a deployment and `codepush_list_deployments` lists them. All seven deployment tools belong to Bitrise MCP, a mobile CI/CD plugin in the Claude marketplace.